`projectMessagingEnabled` lets Claude send messages between a user's own projects in a third-party (3P) deployment of Claude Desktop. The setting was added in v20.24353.0 (2027-01-05) and is off by default. Turning it on isn't enough by itself: `projectCoordinatorEnabled` has to be on as well, and Claude sends the messages only after the user allows it.